`@anthropic-ai/bedrock-sdk`, `@anthropic-ai/vertex-sdk`, `@anthropic-ai/foundry-sdk`, `@anthropic-ai/aws-sdk`, and `@anthropic-ai/google-cloud-sdk` are the Claude TypeScript platform packages. Each of them moves from the MIT License to the Apache License, Version 2.0, in its own 1.0.0 release, as part of the license change that accompanies Claude API version `2026-10-21`.